**Q: I've configured hooks in my Claude Code settings file for ages. Now I see that mods have "hooks" too. Those are the same thing, right?**

No. Claude Code uses the word "hook" for two different mechanisms, and both run on events.

What you've been configuring is a **settings hook**: a shell command, an HTTP request, or a prompt, set up in a settings file.

A **mod's hook** is an event handler. A mod is a plugin written in JavaScript or TypeScript, and its hooks are functions that run inside Claude Code instead of being commands, requests, or prompts in a settings file.

When the topic is mods, a plain "hook" means a mod's handler, and "settings hook" means the settings-file kind.